# Environment Keys for Rivet-Based Zoom Integrations

The partner-built Zoom plugin for Claude, kept in the anthropics/knowledge-work-plugins GitHub repository, helps with planning, building and debugging Zoom integrations. Its Rivet SDK skill contains a reference file that standardizes the `.env` keys a Rivet-based integration reads. Each name begins with `RIVET_`, and the keys fall into two groups: core keys, which hold credentials, secrets and OAuth settings, and port keys, which hold port numbers.

Among the core keys, only two are marked as required in every case. `RIVET_CLIENT_ID` holds the OAuth or product client ID that a module uses, and `RIVET_CLIENT_SECRET` holds the matching client secret. Both values appear in the Zoom App Marketplace, on your app's Basic Information page, labelled Client ID and Client Secret. Every other core key carries a condition, such as a particular OAuth model or a particular kind of flow.

One such conditional key is `RIVET_WEBHOOK_SECRET_TOKEN`. It is required for receiver flows, and its job is to verify webhook requests. Its value is the Secret Token shown in the Zoom App Marketplace on the Feature / Event Subscriptions / Access page.

The port group starts with `RIVET_PORT`. This optional key sets the HTTP receiver port when an integration runs a single module, and the reference says its default is often 8080.

A single-module receiver can therefore list its keys like this, with `RIVET_PORT` added if the port needs to be set:

```env
RIVET_CLIENT_ID="..."
RIVET_CLIENT_SECRET="..."
RIVET_WEBHOOK_SECRET_TOKEN="..."
```